Claude losing every tool in an MCP App's view at once, including the well-formed ones, can be traced to a view-wide limit. A 65th tool is enough, since the maximum is 64. So is a set of definitions whose combined JSON exceeds 1 MiB. A single tool whose `inputSchema` has anything other than `type: "object"` at its root has the same effect. These are the count, total size, and input schema type limits on app tools, the tools that a view registers for Claude to call.